Suppose an application requests only one-hour prompt caching from the Claude API and has web search enabled, yet some tokens are reported as written with a 5-minute lifetime. Results from server tools, web search among them, get cached automatically, which can produce those writes. The per-lifetime counts are `ephemeral_5m_input_tokens` and `ephemeral_1h_input_tokens`. Added together they equal `cache_creation_input_tokens`, and both sit in the `cache_creation` object under `usage`:

```json
"cache_creation": {
  "ephemeral_5m_input_tokens": 148,
  "ephemeral_1h_input_tokens": 100
}
```

With these values, `cache_creation_input_tokens` reads 248.